**Plugins in Claude Desktop SSH remote sessions**

Plugins get to an SSH remote session by being copied. Claude Desktop takes plugins from the organization's allowed marketplaces and copies them to the remote host, where Claude Code runs. Each plugin's `hooks` directory is part of the copy, subject to the limits on plugin hooks.